**Q: Odd one. My labeler uses a tiny `max_tokens` because it only needs a word back. On Claude Haiku 5.5 I sometimes get a response with no answer text at all. Is my limit invalid now?**

Your `max_tokens` value is still valid on Claude Haiku 5.5. What changed is what gets charged against it. Adaptive thinking, where the model chooses when and how much to think, is on by default, and thinking tokens count toward `max_tokens`. With a small limit, the thinking can use up the allowance, so the response ends after a `thinking` block before any text is written. Revisit the limit you carried over from Claude Haiku 4.5 and leave room for thinking as well as the label.